Suppose a tech lead is sketching what a coding agent should do between receiving a ticket and writing code, and wonders how often it should stop to ask a person. Garner Health's standardized software development lifecycle in Claude Code, described in Anthropic's August 7, 2026 article "Running auto mode in production," gives one sequence. The agent picks up a task. It explores the context it has access to. It commits context files to the repository. It runs what platform engineering manager Evan Magnussen calls "antagonistic research," pressure-testing its own assumptions. Then it moves on to implementation. The agent pauses for a human only when it needs context it can't find on its own. Magnussen and most of his colleagues use auto mode in every session; in that mode a classifier, rather than a person, evaluates each action.